**Q: I'm new to Claude for Financial Advisors. What will Claude tell me before saving a client portfolio during meeting prep?**

The `/pre-meeting` skill in Anthropic's plugin requires the request to say what would be saved, where, under what name, why, that it stays, and both answers, including no. Its wording, with the brackets filled in:

> "Nothing is saved for [household] in your [platform] library, so to run its risk and stress-test analytics I need to save these holdings there as "[name]", and I can't delete it afterwards — OK to save it, or should I leave the analytics out?"

The platform is your portfolio analytics platform, for example BlackRock Advisor Center. The request stays short enough to answer with a word, and merely announcing an upcoming save does not count as asking.